**Long-running agent, hundreds of stale tool outputs. Which Claude API feature drops them without me rewriting the history?**

Context editing does. Include `context_management` in the request with an edit of type `clear_tool_uses_20250919`, and send the beta header `context-management-2025-06-27`. It clears old tool results later in a conversation, and any images inside those results are cleared with them.

Use it in place of your own cleanup code. On models with preserved thinking, a client that clears, shortens, or re-encodes a tool result it already sent makes the thinking after it invalid. With context editing, you keep sending the earlier messages as they were. If a result is simply too large, shorten it before its first send.